The Oneteam connector is an integration in the Claude marketplace that gives Claude native access to a user's Oneteam Employee Experience Platform. With it, the user can run and analyze their organisation through natural language. The connector has a fixed scope: each of its tools operates on one organisation, and that organisation is one the user belongs to.